**Beta header: definition and a tunnel example**

A beta header is a value sent with a Claude API request to gain access to experimental features and new model capabilities that are not yet part of the standard API. `mcp-client-2025-11-20` is one such value: on the Messages API it is accepted as the required header for MCP tunnels, the research preview that reaches private Model Context Protocol (MCP) servers. It travels in the `anthropic-beta` header, and the Python SDK takes it as an argument to `client.beta.messages.create`:

```python
betas=["mcp-client-2025-11-20"]
```